An auction-house cataloging agent on Claude Fable 5.1 has three needs: a nudge on every turn, different instructions when work moves from furniture to jewelry, and a way to keep long sessions manageable. Its developer plans to rewrite the history for each.

Rewriting earlier content fails the Claude API's prefix check on thinking blocks, so each need has an append-only replacement. New instructions or tools go in a mid-conversation system message, with `system` and `tools` left untouched. Trimming is left to server-side compaction or context editing. The per-turn nudge becomes a turn-scoped system message, which the API clears once a later user message exists. That feature is in beta and requires the `mid-conversation-system-clear-at-2026-08-21` header. In Python:

```python
messages.append(
    {
        "role": "system",
        "content": "Record dimensions in centimeters.",
        "clear_at": "next_user_message",
    }
)
```

A fresh copy is appended each turn, and earlier copies stay in the array unchanged.